The comparison spreadsheet that Claude made for Hana, a pastry chef, rates every factor equally. Nightlife counts as much as food, which does not reflect why she travels. She starts multiplying scores on a calculator to correct the ranking.

A follow-up prompt in the same Claude app conversation does this work instead. Claude can reweight the analysis, add new dimensions, or adjust the criteria to match a person's priorities. Hana writes: "The current ratings weigh all factors equally, but I care most about culture and food. Can you add a 'weighted score' column that emphasizes those dimensions? Also add a 'language barrier' rating since I don't speak these languages." The weighted score column is the reweighting, and the language barrier rating is a new dimension. A traveler who cared more about adventure activities or family-friendliness would name those factors instead.